Marisol manages a community theater's inbox and is experimenting with Anthropic's email-agent demo from the claude-agent-sdk-demos repository. She clicked a cleanup button in the chat, wasn't sure it had registered, and clicked again. Now she asks the volunteer who wrote it whether running it twice is something the code should be ready for.

The demo's action-creator skill lists idempotency among its best practices for actions, the user-triggered operations that appear as clickable chat buttons. Its wording is: "Design handlers to be safely re-runnable when possible." A handler is the exported `handler` function that carries out the operation with the given parameters, and idempotency here means that executing it again is safe.

The qualifier "when possible" is part of the guidance, so it is a design goal rather than an absolute rule. The volunteer should write the cleanup handler with a second click in mind.